**Q: I came across a folder called `simple-chatapp` in Anthropic's agent demos repo on GitHub. What is it supposed to be?**

That folder holds Simple Chat App, a minimal chat application whose job is to demonstrate the Claude Agent SDK. It is one directory of the GitHub repository anthropics/claude-agent-sdk-demos. The app pairs a React frontend with an Express backend, so you chat in a browser while the agent runs on the server. Its README describes it as "an example app for demonstration purposes" and lists four things to consider before production use: isolating the Agent SDK in a separate container or service, persistent storage, transcript syncing and authentication.